**Uploading a PDF and asking Claude about it in C#**

The Claude Files API lets an application upload a file and then point to it by ID inside a message. It has left beta. With the Anthropic C# SDK at version 12.41.0 or later, you call it through `client.Files` and send no beta header. The request and response types, including `FileUploadParams` and `FileMetadata`, come from the `Anthropic.Models.Files` namespace.

The first step is the upload. `client.Files.Upload` takes a `FileUploadParams` whose `File` property is a `BinaryContent`, and it returns a `FileMetadata` object. The value you need afterwards is `meta.ID`.

The second step is the reference. A user message carries a list of content blocks, and a PDF goes in as a `DocumentBlockParam` whose `Source` is a `FileDocumentSource` holding that ID. A `TextBlockParam` beside it carries the instruction.

```csharp
using System;
using System.Collections.Generic;
using System.IO;
using Anthropic;
using Anthropic.Core;
using Anthropic.Models.Files;
using Anthropic.Models.Messages;

AnthropicClient client = new();

FileMetadata meta = await client.Files.Upload(new FileUploadParams
{
    File = new BinaryContent
    {
        Stream = File.OpenRead("doc.pdf"),
        FileName = "doc.pdf",
        ContentType = new("application/pdf"),
    },
});

var message = await client.Messages.Create(new MessageCreateParams
{
    Model = "claude-opus-5-6",
    MaxTokens = 1024,
    Messages =
    [
        new UserMessageParam
        {
            Content = new List<ContentBlockParam>
            {
                new DocumentBlockParam { Source = new FileDocumentSource { FileID = meta.ID } },
                new TextBlockParam { Text = "Summarize this document." },
            },
        },
    ],
});
Console.WriteLine(message.ID);
```

Note the two spellings of the identifier property: the upload result exposes `ID`, while the document source expects it in `FileID`. The message itself is created with `client.Messages.Create`, here against `claude-opus-5-6` with `MaxTokens = 1024`.